**The golden answer as a rubric**

A "golden answer" is the reference against which an eval compares a model's output. For the open-ended questions in the Claude Cookbook recipe "Building evals" (March 3, 2024), each golden answer is written as instructions on what a correct response must contain, for example: "A correct answer states that the Kansas City Chiefs defeated the San Francisco 49ers." When the recipe moves from human grading to model-based grading, it keeps the same eval and the same completions, and it hands each golden answer to the Claude grader as the rubric.